The **Welcome** step opens the Claude for Government organization setup wizard, and it is not where single sign-on or provisioning are set up. The tenant administrator configures both, outside the wizard. Members appear in the organization once they sign in through the tenant's identity provider, on one condition: the tenant administrator's routing rules must send them to this organization.